A freelance C++ programmer named Tomás has one week to add camera, messaging, screen presenting and custom data to a client's Windows app, and he wonders whether each feature needs a different approach. The SDK Architecture Pattern guide in the Zoom plugin, part of Anthropic's knowledge-work-plugins repository, summarizes the Windows Zoom Video SDK in three steps: "Get singleton → Implement delegate → Subscribe & use." It says this works for every feature, including video, chat, screen share and the command channel.

A singleton is the one object for a feature, fetched from the SDK. The delegate is a class implementing `IZoomVideoSDKDelegate` that receives events. The last step registers it, before joining, and calls methods. For chat:

```cpp
IZoomVideoSDKChatHelper* chatHelper = sdk->getChatHelper();
sdk->addListener(new MyDelegate());
chatHelper->sendChatToAll(L"Hello everyone!");
```

Here `MyDelegate` overrides `onChatNewMessageNotify`. Tomás repeats the steps with `getVideoHelper()`, `getShareHelper()` and `getCmdChannel()`.